# Worked example: tracing product visuals in the commerce-agents retail example

A developer exploring the retail storefront in the anthropics/commerce-agents GitHub repository wants to account for the visuals of three fictional ACME products. The reference is `IMAGE-CREDITS.md` in `examples/retail/storefront-web/public/products/`, which pairs each image file with its product, origin, creator and license.

**Case 1: the aquarium kit.** The ACME Paws 10-Gallon Aquarium Starter Kit uses `AR-1508.webp`. Its row gives flickr as the origin, Dennis S. Hurd as the creator and CC0 1.0 as the license. CC0 1.0 is a dedication to the public domain and carries no attribution requirement, so the creator's name is recorded for provenance.

**Case 2: the poster set.** For the ACME Playroom Solar System Poster Set (4 pc), the file is `AR-2108.webp`, found on rawpixel with `libraryofcongress` as creator. This is the one row out of nine that is not labeled CC0 1.0. It reads "Public domain (1880s print, Library of Congress)". Together, the first two cases cover the only two statuses found in the directory: an image is either under CC0 1.0 or is a public-domain work.

**Case 3: a product with no picture.** Suppose the developer picks a catalog item that has no image in the directory. Nothing is broken. Such products fall back on purpose to the emoji tiles built into the storefront.

The developer can therefore sort any product into one of two groups: those shown with a public-domain image whose origin is listed in the credits table, and those shown with an emoji tile.